If a request made with the `anthropic` Python SDK 1.x carries the application's value where a built-in header value was expected, look for a name collision. A different casing does not keep the two headers apart: only the later entry survives, even when the earlier one was added by the SDK. The cause is case-insensitive header matching, which covers entries in `extra_headers`, `default_headers`, `ANTHROPIC_CUSTOM_HEADERS` and `with_options(default_headers=...)`.